**Testing Claude apps gateway under load with no provider calls**

An operator may want to put heavy traffic on a Claude apps gateway deployment, such as one running on Amazon ECS Fargate or Amazon EKS, while making no calls to the model provider behind it, whether that is Amazon Bedrock or Claude Platform on AWS. The gateway includes a mode intended for this purpose, called load-test mode.